**Making the edited replay fail outright**

A developer whose production code must handle rejected requests may want to watch the Claude API return a 400 for tampered history. On models with preserved thinking, such as Claude Fable 5.2, a thinking block that follows an edited turn is either dropped or causes the request to fail. The Python probe's self-test shows the drop by default, and the `--mode error` flag selects the failure:

```text
python3 shared/preserved-thinking-migration/drop_block_probe.py --self-test --model <the target model id> --yes --mode error
```

Run it with a test key, after approving the cost of its three requests.